`review-changes` is a sample skill in the `code-quality` template of the create-cowork-plugin skill, from Anthropic's knowledge-work-plugins repository. It tells Claude to begin by listing the changed files:

```
git diff --name-only
```

For each file, Claude is to read it, check it against the `coding-standards` skill for style violations, identify potential bugs or anti-patterns, and flag any security concerns. The skill ends with a summary that gives the file path, the issue severity (Error, Warning, Info), a description and a suggested fix.